A journalist has two kinds of PDF on her desk: very long reports from which she wants only the words, and budget documents whose tables she wants as structured data. She wonders whether one tool suits both. The pdf skill's reference in Anthropic's anthropics/skills repository gives separate advice for each case. It says that `pdftotext`, a command-line tool from poppler-utils, is fastest for plain text extraction, so it fits the long reports. It recommends the Python library pdfplumber for structured data and tables, so that fits the budget documents. pdfplumber pages have an `extract_tables` method for this purpose.

The reference adds one warning, which is to avoid `pypdf.extract_text()` for very large documents. If her existing script pulls text from the longest reports with pypdf, that is the part to change.